Cutting a Claude API token bill by 50% against standard prices is possible for work that can wait, such as summarizing an archive of articles. The price of the discount is asynchronous handling: submit the Messages API requests, poll until processing is complete, then fetch the results. The feature offering this trade, on all token usage, is the Message Batches API at `POST /v1/messages/batches`.